`default_inference_geo` does not lock a Claude Platform workspace to one location. It is the fallback for requests that omit `inference_geo`, and any request may override it with another allowed geo. The setting that imposes a real limit is `allowed_inference_geos`: a request naming a geo outside that list gets a 400 error. The default itself has to be one of the allowed geos.